**True or false? Checking assumptions about moving to Claude Sonnet 5.6**

Each statement concerns Messages API code that is switching to Claude Sonnet 5.6.

**1. "Every starting model has to replace forced tool use."**
False. Forced tool use, in which a request obliges the model to call a tool, returns an error on Sonnet 5.6. Code coming from Claude Sonnet 5, 4.6, 4.5 or 4, or from Claude Haiku 5.5 or 4.5, replaces it with `auto` plus strict tools. The steps for Claude Sonnet 5.5 don't include this one.

**2. "Claude Sonnet 5.5 has the shortest path."**
True. The other starting models all need more steps.

**3. "So a Sonnet 5.5 service on the Claude API can shift all its load at once."**
False. Moving heavy traffic gradually on the Claude API is a step listed specifically for Sonnet 5.5.

**4. "A batch job written for Claude Sonnet 4.6 may need a smaller output cap."**
True. Batch requests must be limited to 128,000 output tokens. That step covers migrations from Sonnet 5.5, Sonnet 5, Sonnet 4.6 and Haiku 5.5.

**5. "Claude Sonnet 4.5 users must update the text editor and code execution tools."**
False. That update belongs to migrations from Claude Sonnet 4.

**6. "Sonnet 4 code has a stop reason to start handling."**
True. Code leaving Sonnet 4 should handle the context window stop reason. The Sonnet 4 steps also cover earlier Sonnet models, such as Claude Sonnet 3.7.